Katrin, a translator using a German keyboard on Windows, is writing a document with Claude. A colleague told her Ctrl+/ shows the available key combinations, but no such list opens when she presses it.

Claude Docs does list its own shortcuts. With focus anywhere inside a doc, Cmd+/ (Ctrl+/ on Windows) opens the list, even while typing or in a view-only doc. When focus isn't in a text box, ? on its own opens it too. Escape closes it.

Katrin's layout is the exception. On keyboards where / is typed with Shift+7, such as German, Italian, and Nordic layouts, Cmd+/ or Ctrl+/ is the numbered list shortcut. She should press Escape to leave the text, then press ?.

From the artifact panel's header, Cmd+/ (Ctrl+/ on Windows) opens the shortcut list for Claude itself, which doesn't cover artifacts.